`/onboarding` and `/prospect-intake` are two skills in Anthropic's Claude for Financial Advisors plugin. `/onboarding` is the guided first-run setup: it learns the advisor's firm, priorities and tech stack, then connects the advisor's tools and runs a sample demo. `/prospect-intake` takes a prospect's statements and normalizes them into three outputs, namely a summary, an analyst handoff and a what-to-expect memo.